Oren, a site reliability engineer, wrote a Claude Code skill for releasing a service and marked it so that only a person can launch it. His worry is what happens when Claude tries to call the skill anyway and is refused: it might try to carry out the same steps by hand.

The marker is `disable-model-invocation`, and a skill that carries it is refused when Claude tries to invoke it. Claude Code 2.1.222 improved that refusal. The message now tells Claude to ask the user to run the skill instead of replicating its workflow. When Oren's release skill is blocked this way, the instruction Claude receives from Claude Code is to ask Oren to run the skill himself, not to reproduce its steps.